**A 503 when Anthropic can't get to your key**

Sometimes Anthropic is unable to reach the customer-managed encryption key (CMEK) of a Claude Platform workspace, and the request ends with HTTP status 503. Send the request again shortly. Should the failures keep coming, confirm in your key management service that the key is available, or get in touch with Anthropic support. Unlike the 400 errors `cmek_key_disabled` and `cmek_key_network_blocked`, this retry-first case is reported as `cmek_key_unreachable`.